**My observability vendor doesn't appear in the Provider list on Claude's OpenTelemetry destination form. Am I stuck?**

Not at all. In the Claude Console, the **Provider** field accepts **Custom** for any observability platform that isn't listed. With **Custom**, you describe the connection yourself through **OTLP endpoint URL**, **Request headers** and, optionally, **Traces endpoint URL**. Choosing a listed platform changes the form: the Console asks for that platform's details, such as an API key, in place of those three fields. Your vendor's endpoint still has to be OTLP/HTTP, accept protobuf encoding, and be served at an HTTPS URL on port 443.